**Timeline: how a marketing-monday run ends, and what follows**

The marketing-monday skill in Anthropic's Small Business plugin gathers growth numbers, customer reviews and a competitor scan. This is what it tells Claude to do once those three inputs are in hand.

**The merge.** The inputs become one brief with three actions at the end. The skill counts the output as failed if it reads as a growth section, then a review section, then a competitor section with no connective sentence between them.

**The delivery.** The brief appears as a single page in chat, actions last. Claude makes one offer to save it as a file or post it to Slack, and does not repeat it.

**The cadence question.** Claude offers once to run the briefing weekly. An explicit yes leads to setting the schedule and confirming the day and time. After a no, or no answer at all, Claude moves on and does not raise the question again in that run.

**The close.** One line states what was delivered: the week's headline and the three actions. Claude then offers the single most relevant next step with its exact trigger phrase. That is usually "win back quiet customers" (`/reactivate`) when the quiet-customer list is worth working. Up to two more offers may come from the table of the router, the plugin component that picks a skill from a plain-English request. Examples are "what should I promote?" (`content-strategy`) and "who should I call?" (`lead-triage`). Three offers is the ceiling, and nothing the owner declined this session is offered again.

**Later scheduled runs.** Each one compares against the previous run and rolls the baseline forward, because change only means anything against a baseline.